**Q: I've heard other people publish their own legal skills for Claude. How would I find one and check it before letting it into my setup?**

Use the `legal-builder-hub` plugin in Anthropic's Claude for Legal. Begin with `/legal-builder-hub:cold-start-interview`, which runs a practice profile interview and recommends a starter pack. Four commands then handle discovery and vetting:

- `/legal-builder-hub:registry-browser` searches watched registries for community legal skills.
- `/legal-builder-hub:related-skills-surfacer` suggests community skills based on activity in other plugins.
- `/legal-builder-hub:skills-qa` evaluates a skill against the Design Framework.
- `/legal-builder-hub:skill-installer` installs a community skill with trust checks.

The README explains the caution: nobody certifies community skills, and installed code runs with access to matter files, the practice profile and research connectors.